**Glossary: Compliance API session terms for Claude Enterprise**

The Compliance API session endpoints are available only to Claude Enterprise organizations. These terms come up whenever you work with them.

**Local session.** A conversation with Claude that runs on a user's machine while the user is signed in with a Claude Enterprise account. The products are Cowork in Claude Desktop; Claude Code in the terminal, Claude Desktop, or an IDE extension; the Claude Science desktop app; Claude for Microsoft 365 in Excel, PowerPoint, Word, and Outlook; the Claude add-ins for Google Docs, Google Sheets, and Google Slides; and the classic side panel and scheduled shortcuts of the Claude in Chrome extension. Coverage is stable for Cowork, Claude Code, and Claude for Microsoft 365, and in beta for the rest.

**`clls_` and `cse_`.** The ID prefixes of local sessions and of remote (cloud) sessions, respectively.

**`product_surface`.** The response field that identifies the product. Local values are `cowork`, `claude_code`, `claude_science`, `claude_in_chrome`, and anything starting with `office_agents`. Remote values are `cowork_remote`, `claude_tag`, and `claude_projects`; the last two are in beta.

**Local session endpoints.** Three `GET` routes: `/v1/compliance/apps/sessions/local` (metadata list), `/v1/compliance/apps/sessions/local/{session_id}` (one session's metadata), and `/v1/compliance/apps/sessions/local/{session_id}/messages` (one transcript). Each needs the `read:compliance_user_data` scope. They draw only on the shared Compliance API rate limit, and the second request budget for remote session endpoints does not apply to them.

**Pull delivery.** How both session families work: you query and export over HTTPS from Anthropic-hosted infrastructure, using the Compliance Access Key you already have.

**Push delivery.** How OpenTelemetry logging for Cowork and Claude Code works: data streams to your OTLP collector after an admin configures an OTLP endpoint and content-capture settings. You operate the collector and storage and set the retention policies.